**Q: We have several Claude Enterprise organizations under one parent, and I'd love a dashboard of their security settings, ideally with last quarter's numbers too. Can one Compliance API call return all that?**

No, on both counts. The Security posture results endpoint is the right tool for reporting across the organizations under your parent organization, but each call reads a single organization, so you call it once for each. It reports the result of each listed control (a recommended setting or practice, such as single sign-on) as of the time of the request, and it returns no history.

For changes over time, read the Compliance API Activity Feed. It shows what changed, when, and who changed it, recording an activity when someone makes, changes, or clears an attestation on a control.